The attached user profile of a Claude Platform workspace, shown in its `user_profile_id` field, can't be swapped for another, and files and other data don't move between workspaces. That shapes the procedure when an end customer stays with you but their old user profile must be deleted. Start by setting up a new workspace for their new user profile, and move their requests to it. Only then archive the old workspace, which is permanent and stops all its requests, and delete the old profile.